After 330 seconds, the wait for gateway pods to be deleted can time out during the shutdown of an old "This is a beta tunnel" MCP tunnel install in Claude Enterprise.

```bash
kubectl -n mcp-tunnel wait --for=delete pod --timeout=330s \
  -l app.kubernetes.io/instance=mcp-tunnel,app.kubernetes.io/component=gateway
```

Hold off on repeating the scale and wait commands. First find out whether a pod is stuck on the cluster by listing what remains with `kubectl -n mcp-tunnel get pods`.